Create once, reference by ID: that is the rule for agents in Claude Managed Agents. An agent continues to exist after the code that defined it has finished, it carries a version, and many sessions can use it. Building another one for every request is therefore the wrong pattern. The application keeps the identifier from a single `agents.create` call and supplies it to all subsequent `sessions.create` calls, both found under `client.beta` in the TypeScript SDK.